**Q: Python. Evaluating a Claude prompt against many test questions. How do I avoid rewriting the prompt for each one?**

Write the prompt once as a template with a placeholder for the input. In Python, an f-string does this:

```python
prompt = f"""
Please answer the user's question:

{question}
"""
```

Here `{question}` is the placeholder. Every question in your eval dataset, which is the set of sample inputs you test with, gets interpolated into that spot. The instruction text stays the same from one test to the next while the question changes. With `question` set to "How do I make oatmeal?", the result is a complete prompt that is ready to send to Claude. When you later revise the prompt, you edit this one template and run the dataset through it again.